To check whether an AI model can write research code, one approach is to execute what it produces against tests authored by scientists. A standard test of this kind poses 80 research problems covering 16 fields, each to be solved with code. In the Claude Academy course AI Fluency for Scientists (beta), the science benchmark that works this way is SciCode.